**Addressing and authenticating a Grafana API call**

To reach a Grafana instance over HTTP, a caller needs a base address and a token. The address is `${GRAFANA_URL}`, and the token travels in the header `Authorization: Bearer ${GRAFANA_TOKEN}`. Whenever the call sends a body, it also needs `Content-Type: application/json`. These conventions open the Grafana HTTP API endpoint reference that ships with the grafana-api skill, which Anthropic publishes inside the Grafana plugin of its claude-tag-plugins repository on GitHub.